Editing a TypeScript listener while developing the Claude Agent SDK email-agent demo (anthropics/claude-agent-sdk-demos) causes that listener to be loaded again, because file changes trigger a reload. A listener here is a file that handles email events, such as one that labels finance messages. This development-time behavior is called hot-reload.